An integration manager wants to know what buyers recently paid for businesses like the one her firm is studying. S&P Global's Corporate Development (Corp Dev) tear sheet shows precedent transactions when the M&A tools return recent deals involving the company's peers or the same sub-sector. The columns are Date, Target, Acquirer, EV ($M), EV/Rev and EV/EBITDA, where EV is enterprise value. The table is framed as context: "Recent transactions in [sub-sector] have valued targets at X–Yx revenue." When the tools have no such data, the skill tells Claude to note "Precedent transaction data not available from data source" rather than omit it silently. Claude is also told not to fabricate precedent multiples.